How long does a file uploaded for use with Claude stay stored? An explicit deletion ends its retention, and so does the arrival of the expiration configured for that file. Using the file's `file_id` in a Messages API request is not one of those ending events, so the same upload can serve many requests. This is the retention rule of the Files API on Claude Platform.